Security teams and development teams both work on vulnerabilities, and a unified view lets them see the same picture. For users of the Checkmarx application security platform, that view covers three things: the status of findings, the status of triage, and the status of remediation. According to the product's listing on the Claude Marketplace, all three are tracked in Checkmarx One.